A `stop_reason` arrives only with success: it sits in the body of a Claude Messages API response that contains a message, and it states why generation stopped normally. Values such as `end_turn`, `max_tokens` and `refusal` fall in this group. Errors form a separate category. They are failed requests, marked by a 4xx or 5xx HTTP status code, and what comes back holds error details about the processing failure.